**What does the Sitelas website plugin for Claude actually include?**

According to its Claude marketplace listing, Business Websites by Sitelas offers four things for a local business's website. The first is quote forms. Second, replies to new enquiries are drafted in Claude. Third, the owner updates prices and services by chat, so a painter who changes a rate or adds a service would tell Claude in conversation. Finally, the site can use the business's own domain. The listing frames all of this as part of building and running a business website from Claude, for trades and local services such as roofers, landscapers, spas and clinics.